**Q: Beyond the headline percentages, what changed day to day at TRY once Claude was in place?**

Anthropic's case study on TRY, the Norwegian communications group using Claude Enterprise, reports several operational changes. Research processes that previously took days were completed in hours. First-draft quality improved, so fewer revisions were needed. On the business development side, TRY gained capacity to respond to RFPs (requests for proposals) and new business opportunities. The case study also says the administrative burden on creative and strategic staff went down, and it reports greater job satisfaction as people focused on more meaningful work.